All, only some, or all but a few: a developer decides how much of a remote Model Context Protocol (MCP) server's tool list Claude receives in a Messages API request. These correspond to enabling every tool, allowlisting specific tools and denylisting unwanted ones. A tool that needs different treatment can also be configured individually with custom settings. This flexible and per-tool configuration belongs to the beta MCP connector.